After a deployment script runs, Ingrid, a release manager, wants a quick check that the vault it was meant to create now exists. Her habit has been to download every vault record from the Claude API and sort them by date on her laptop.

That sorting step is unnecessary. The beta List Vaults endpoint, `GET /v1/vaults`, returns the vaults in its `data` array ordered newest first, so the most recent ones lead the first page. A small page is enough for her check:

```bash
curl "https://api.anthropic.com/v1/vaults?limit=5" \
    -H 'anthropic-version: 2026-10-21' \
    -H 'anthropic-beta: managed-agents-2026-04-01' \
    -H "Authorization: Bearer $ANTHROPIC_API_KEY"
```

The `limit` parameter caps the page at five vaults. Archived vaults are left out by default, so they will not appear among these five.